# Worked Example: A Five-Year UK Request to the LSEG `/macro-rates` Command

An analyst using the partner-built LSEG Financial Analytics Plugin wants to see where UK real rates stand and how today's yields compare with the past five years. She enters:

```
/macro-rates GB 5Y
```

**Reading the arguments.** The command accepts `<country e.g. US> [timeframe e.g. 5Y]`. `GB` fills the required country slot, which could also have held a code such as US, DE, JP or CH. `5Y` fills the optional timeframe for historical series; without it, the command would have used its 3Y default. She names no specific indicators, which is allowed because that input is optional.

**From country to currency.** GB maps to GBP under the command's mapping, which also pairs US with USD, DE with EUR and JP with JPY.

**Where the currency is used.** In the real rate step, the command tells Claude to call `inflation_curve` for the currency, first to search and then to calculate. Here that means GBP. At key tenors (maturities), Claude is to compute the real rate as the nominal yield minus breakeven inflation, then say whether real rates are accommodative or restrictive.

**Where the timeframe is used.** In the historical step, Claude is directed to call `tscc_historical_pricing_summaries` for the benchmark yield's RIC, its instrument code, over the user's timeframe, which is five years in this request. Two assessments follow: where current yields sit within their historical range, and which direction the trend is running.